The technical lead at a landscape architecture studio has a folder holding planting-schedule rules and a proposal template, and wants Claude in the browser to follow them without a fresh paste each morning. Custom Agent Skills on claude.ai do this. A custom Skill is a directory built around a `SKILL.md` file, whose YAML frontmatter gives the required `name` and `description`, with the template bundled beside it.

On claude.ai the Skill is uploaded as a zip file. Two conditions apply: the plan must be Pro, Max, Ultra, Team or Enterprise, and code execution must be enabled. Once the Skill is available, Claude uses it automatically when a request is relevant.

The zip upload is the claude.ai method. The Claude API takes custom Skills through the `/v1/skills` endpoints, and Claude Code reads them from `~/.claude/skills/` or `.claude/skills/`.